An audit report that expresses each Claude workspace override as a fraction of the organization's setting can take both numbers from a single Rate Limits API response. It has one exception to handle: when the organization has no configured limit for a limiter type, the organization-level number is `null` and there is nothing to divide by. In the default, overrides-only output of `/v1/organizations/workspaces/{workspace_id}/rate_limits`, the override is in `value`, and the organization's figure for the same limiter is in `org_limit`.